Lifecycle ordering is labeled a "Very Common Bug" in "Forum-Derived Top Questions (Video SDK)", a reference in the Zoom plugin of Anthropic's knowledge-work-plugins repository. It says developers frequently call Zoom Video SDK APIs out of order, and it gives the required order:

1. `client = ZoomVideo.createClient()`
2. `await client.init(...)`
3. `await client.join(...)`
4. `stream = client.getMediaStream()` (only after join)
5. `await stream.startVideo()` / `await stream.startAudio()`